**Q: I assumed I'd need to buy an evaluation platform before I could measure my Claude API prompts. Is that the entry price?**

No. Paid tools for prompt evaluation exist, and so do various open source ones, and there are many different ways to put such a workflow together. None of that changes the core process, which improves a prompt systematically through objective measurement: draft a prompt, build a dataset of sample inputs, send them through Claude, have a grader score the responses, then revise the prompt and repeat. Once you understand that loop, you can start small and scale up as your needs grow. Claude Academy's teaching example of the workflow uses only three questions and one short prompt template.